Source attribution in the privilege-log-review skill (litigation-legal plugin, Anthropic's claude-for-legal repository) means that Claude is told to tag every rule reference and authority in its review output with where it came from. Citations retrieved from a legal research connector get `[Westlaw]`, `[CourtListener]`, `[Trellis]`, `[Descrybe]` or the MCP tool name. Web results get `[web search — verify]`, and citations recalled from training data get `[model knowledge — verify]`. A citation supplied by the reviewing attorney is marked `[user provided]`.